**Every Claude Code flag works with `-p`, right? I want to add `--bg` or `--cloud` to my scripted call.**

No, some options don't combine with `-p`, the flag for non-interactive runs. Those two need care.

`--bg` is rejected together with `-p`, and Claude Code gives an error naming the conflict.

`--cloud` depends on what you pass with it. If you supply a task description along with `-p`, Claude Code rejects the command, again with an error that identifies the conflict. If you supply a session ID, the combination is accepted and does something different: Claude Code queues a message into that cloud session and then exits.

Options such as `--continue`, `--allowedTools`, and `--output-format` are commonly used with `-p`.